# How to Write the Description of a Claude Code Plugin Agent

A Claude Code plugin agent is a Markdown file with YAML frontmatter. The agent-development skill in Anthropic's plugin-dev toolkit (repository anthropics/claude-plugins-official) calls the required `description` field the most critical one. It tells Claude when to trigger the agent, and it enters the context whenever the agent is registered so that the harness can choose when to dispatch. The steps below follow the skill's guidance.

1. **Open with the triggering conditions.** Begin with the words "Use this agent when" and state the conditions.
2. **Summarize the typical triggers in short prose.** Name 2-4 scenarios.
3. **Cover both directions of triggering.** Proactive triggering means that the assistant invokes the agent itself, and reactive triggering means that the user requests it.
4. **Allow for varied wording.** Include different phrasings of the same intent.
5. **Mark the limits.** Be specific about when the agent should not be used.
6. **End with a pointer.** Refer to the "When to invoke" section in the agent body.

The triggering conditions, the prose summary and the pointer are the three mandatory parts, and they fit this format:

```
Use this agent when [conditions]. Typical triggers include [scenario 1 in prose], [scenario 2 in prose], and [scenario 3 in prose]. See "When to invoke" in the agent body for worked scenarios.
```

Detailed scenarios go in the Markdown body. Under the "When to invoke" heading, write two to four prose bullets, each with a bolded scenario name, an account of the situation and the action the agent should take:

```markdown
## When to invoke

- **[Scenario name].** [What the situation looks like and what the agent should do.]
- **[Scenario name].** [Same.]
```